**Show the desired brevity instead of forbidding length**

Suppose an assistant keeps explaining more than its users need. Telling it what to avoid, or showing it bad samples, tends to help less than showing it a reply written at the appropriate level of concision. That preference for positive examples applies when prompting Claude Sonnet 5. For a general reduction in verbosity on the same model, a direct instruction in the prompt can be added:

```text
Provide concise, focused responses. Skip non-essential context, and keep examples minimal.
```